An infrastructure engineer named Dalia wants to attend a live online training on Anthropic's coding tool, but her on-call rotation makes any single fixed date a gamble. If an event happens once and lands during her shift, she misses it.

The Virtual Claude Code Workshop avoids that problem because it recurs. It is an online workshop on Claude Code, presented by Anthropic with Tenex, and it runs as multiple sessions across multiple dates. Each attendee chooses a preferred date and time on the event's form. Dalia can check her rotation, find a week when she is off call, and select a session that fits it. Since the workshop is virtual and lasts 1.5 hours, she only needs to reserve 90 minutes on the day she picks.